Completing a sign-in to an MCP server where no person can be asked, such as in Claude Code's `dontAsk` mode, calls for the `/mcp` command. The reason lies in release 2.1.323, which made the user's confirmation a step before Claude can finish such a sign-in with its own tool. Neither auto mode nor bypass mode skips that confirmation.